**When only one Claude model passes the eval**

Suppose you run several Claude models on the same cases for a difficult task, and all but one score below the minimum share of correct answers that you set. That minimum is the accuracy floor, and models below it are dropped whatever they cost. On a harder task, the single model left standing might be the most capable Claude model, and in that situation it is the correct one to pick.